Whether a tool call in Claude for Excel, PowerPoint, Word or Outlook needed the user's approval at the moment it started is captured on its `agent.tool_execution` span as `manual`, `auto_accept` or `deferred`. The attribute is `tool.accept_decision`. Anyone reading it in a custom OpenTelemetry collector (Claude Enterprise or direct-provider deployments) should not infer from it that a card was displayed or how the user responded, since neither is recorded there. Two kinds of call lack the attribute: those made by PowerPoint slide workers, and those run by the model provider, where `tool.caller` equals `server_tool`.